A security consultant has picked an effort level in Claude Code for a demanding review. Partway through, one of her messages is flagged and Claude Code switches models automatically. She wants to know whether her chosen effort level survived the switch or whether she has to set it again.

Claude Code 2.1.287 changed this behavior in her favor. An automatic model switch after a flagged message now keeps the user's current effort level. It no longer adopts the default effort level of the new model, which is what happened before this release. On 2.1.287 she can continue the review at the level she selected. The change is specific to one trigger, the automatic switch that follows a flagged message.